# Design note: deciding which prompts an MCP server should offer

An MCP (Model Context Protocol) server can publish prompts, which are reusable sets of user and assistant messages that MCP clients invoke. A prompt is written once and run repeatedly, so it should meet three standards:

- **High quality.** The messages are written with care.
- **Well tested.** The prompt has been tried out thoroughly before clients depend on it.
- **Relevant.** The prompt fits the purpose of the server that defines it.

Relevance follows from what prompts are for. An MCP prompt works as a pre-built workflow that brings the server's tools and resources together to accomplish a specific task. When judging a candidate prompt, name the task it accomplishes and the tools and resources of this server that it draws on.

The example server in the Claude Academy course on Claude with Google Cloud's Vertex AI illustrates the pattern in Python. There, the `@mcp.prompt` decorator gives a prompt the name "format", and a function called `format_document` implements it. The task is narrow and clearly stated: rewrite a document in Markdown. The prompt takes a `doc_id` parameter, so the same definition serves whichever document the user selects.

A server author planning a new prompt can follow the same outline: choose one specific task that suits the server, write the user and assistant messages for it, expose the parts that change from run to run as function parameters, and test the result.